**When I type a question into Claude's "Ask Your Org" project, what actually happens? Do I just get a list of links?**

You get a written answer rather than a bare list. In the enterprise search project on Team and Enterprise plans, Claude searches across all of the data sources you've connected, for example SharePoint documents, Slack conversations, Gmail threads and Google Drive files. It then synthesizes what it finds into one unified response with source citations, so you can see where each piece came from. A question like "What were the key decisions from last week's leadership meetings?" is the kind of request it handles.